`models[]` and the other filters of Claude Platform's Usage and Cost Analytics API (beta) all work on `/usage` and on `/cost` alike.

```
GET /v1/organizations/analytics/cost?starting_at=<start>&models[]=claude-opus-5-6
```

Bad filter values aren't rejected. Misspell the model name, or supply an ID that doesn't exist, and the filter matches nothing while no error is returned. Claude Enterprise organizations see the same silent outcome whenever they filter on `api_key_id`, `workspace_id` or `service_tier`.